Lena's nightly job tidies the notes of a support agent for a bicycle shop. This morning the log shows HTTP status 409 for one removal, and the note in question is still in place. She suspects a half-finished operation and wonders what needs repairing.

Her job calls the Delete a Memory endpoint of the Claude API on Amazon Bedrock (beta) with the optional query parameter `expected_content_sha256`. That parameter carries 64 lowercase hexadecimal characters and makes the delete conditional: it proceeds only if the memory's current `content_sha256` equals the value sent. When the two hashes differ, the request fails with status 409 and nothing is deleted, so there is no partial removal to repair.

Lena has two ways forward. She can repeat the request with a value that matches the memory's current `content_sha256`, or she can omit `expected_content_sha256`, which deletes the memory unconditionally.